**When `relay reports this tunnel at capacity` is written**

`relay reports this tunnel at capacity` shows that a Claude Enterprise MCP tunnel refused a tunnel client at its limit. The client writes this line only during roughly the first minute of waiting, so read the log without `--since` when you search for it. A match doesn't always need action: on Helm, an older line from a pod that shows `2/2` under `READY` can be left alone.